**`status` and `updated_at` on Compliance API local sessions**

`status` is absent from local session objects in the Compliance API, while `updated_at` is present. A local session is one that a Claude Enterprise user runs on their own machine, and it has no server-side lifecycle status. Retention governs its visibility instead. The session is captured as the series of Claude API calls, also called inference calls, that the client makes while it runs. Retention applies to each of those captured calls individually.